Address book data in Zoom Contact Center covers address books, address book units, contacts and custom fields. The scope names for this data use the word "contact" rather than "address book", as the classic OAuth scopes reference in the Zoom plugin for Claude (anthropics/knowledge-work-plugins) shows. Get and list operations on those four kinds of object map to `contact_center_contact:read:admin`, and create, update and delete operations map to `contact_center_contact:write:admin`.